**Q: My `PreToolUse` hook checks what Claude reads, yet a file I mentioned with `@` landed in the Claude Code conversation and the hook never fired. Shouldn't it catch every file?**

It doesn't catch that case. `PreToolUse` hooks run before tool calls, and when Claude Code includes a file through an `@` reference, no tool call happens, so the hook has nothing to run on.

If those hooks are how you control what Claude reads, close the gap in one of two ways. Block specific paths by adding a `Read` deny rule for them, or stop `@` references from including files by setting `CLAUDE_CODE_DISABLE_FILE_MENTIONS=1` (Claude Code v2.1.299 or later; ignored in project and local settings).